One output can carry everything an SDK needs to create a Managed Agents session. A configuration that uses the Anthropic Terraform provider can render the whole request body itself, which saves reading the agent's `id`, the `environment_id` and any optional values separately. To see the pattern, look at the `managed-agents/coding-agent` example in `anthropics/terraform-provider-anthropic`. Its output is named `session_request`, and this command prints a body suitable for the SDK's session creation method:

```bash
terraform output -raw session_request
```